**Q: I've never written a prompt for Claude before, and honestly I'm pretty new to all of this. I figured Anthropic's "Real world prompting" course would be a good beginner's intro, since it sounds practical. Is that right?**

No, it is aimed at a different audience. Anthropic designed "Real world prompting," a course in the anthropics/courses GitHub repository, for experienced developers who already have some exposure to prompt engineering. In Anthropic's words, these are developers who have "already dipped their toes into the world of prompt engineering," and particularly those who have completed the "Prompt engineering interactive tutorial," another course in the same repository. Someone who has never written a prompt falls outside that description. For anyone who hasn't yet gone through the interactive tutorial, Anthropic strongly recommends doing so before continuing to "Real world prompting."